Hana, an Owner setting up Claude in Slack for the logistics team, wants Claude to call the company's shipping API. She has the token on her clipboard and is about to paste it into the box that already holds the channel's deployment target and feature flags.

That box holds environment variables, and it's the wrong place. In Claude Tag, an API key, token, or other credential goes in a connector, never in an environment variable. Every session on the environment reads those variables, and Claude can print them. A connector, which defines a system Claude can reach and the credential it uses there, stores the credential outside the sandbox where the session runs and attaches it to matching requests at the network layer. Hana should add the shipping API as a connector and keep the variables for values that every session may see.